**Q: I was fixing a login bug in the Code tab of Claude Desktop, and Claude pointed out a problem in a completely unrelated file. Do I have to deal with that in the same conversation?**

No, you choose where it runs. When Claude Code in the Desktop app notices something worth fixing outside what you're working on, it suggests that work in the chat. If you want the work done, you can run it in a separate session or in the current one. A session is one Code tab conversation with its own chat history, so a separate session keeps the extra task out of your login-bug conversation, while handling it here keeps both jobs in one thread.